To confirm which concurrent upstream request limit a Claude apps gateway replica is running with, read its startup log, where one line reports the value in effect. That line contains the text `upstream requests:`. To tell whether the replica is going over the limit, watch for a warning that repeats no more than once a minute for as long as open requests outnumber the limit. The warning can be found by the phrase `client requests are open`.